`claude-opus-5-6` selects Claude Opus 5.6, the model recommended as the default for most Claude API work, including complex agentic coding. The previous Opus model is Claude Opus 5.5, whose ID is `claude-opus-5-5`. Claude Opus 5.6 comes with a condition that Claude Opus 5.5 doesn't have: it requires 30-day data retention. Some organizations qualify to run it with zero data retention (ZDR) instead of that 30-day period.